**My Claude Code self-hosted runner keeps treating a session as busy for a bit after a background task ends. Can I set something to 0 to switch that off?**

You can tune that hold, but you can't disable it. It's controlled by `SELF_HOSTED_RUNNER_BG_RESULT_GRACE_MS`, which the runner reads from the environment only. It sets how long a session counts as busy after a background task finishes while the follow-up turn that reads the result hasn't started. The default is `30000` milliseconds.

Setting `0`, or any unusable value, falls back to the default. A valid value looks like this:

```
SELF_HOSTED_RUNNER_BG_RESULT_GRACE_MS=60000
```

The variable requires Claude Code v2.1.228 or later. Self-hosted environments are in public beta on Team and Enterprise plans.